Debate students practicing with a rebuttal trainer want to tell the opponent's deliberation apart from the rebuttal. The TypeScript developer has been scanning Claude's output for phrases like "In conclusion" to guess where one ends.

A Claude API stream marks that boundary itself. A `content_block_start` event opens each block, and `event.content_block.type` says whether it is `"thinking"` or `"text"`, which is the moment to print a header. Each `content_block_delta` then carries `event.delta.thinking` for a `thinking_delta` or `event.delta.text` for a `text_delta`.

```typescript
const stream = client.messages.stream({
  model: "claude-opus-5-6",
  max_tokens: 64000,
  thinking: { type: "adaptive", display: "summarized" },
  messages: [{ role: "user", content: "Rebut: homework should end" }],
});

for await (const event of stream) {
  switch (event.type) {
    case "content_block_start":
      if (event.content_block.type === "thinking") console.log("\n[Thinking...]");
      if (event.content_block.type === "text") console.log("\n[Response:]");
      break;
    case "content_block_delta":
      if (event.delta.type === "thinking_delta") process.stdout.write(event.delta.thinking);
      if (event.delta.type === "text_delta") process.stdout.write(event.delta.text);
      break;
  }
}
```

On Claude Opus 5.6, thinking text is empty unless `display: "summarized"` is set.